For work on cases, one identity and fraud plugin in the Claude marketplace lists six tools. They are `didit_case_create`, `didit_case_get`, `didit_case_list`, `didit_case_manage`, `didit_case_search` and `didit_case_statistics`. Cases are one of the areas, alongside blocklists and review queues, in which the plugin's description says investigations can be run. All six belong to the plugin's Model Context Protocol server, the Didit MCP server.